**I'm new to this and my Canva projects are a mess. I assumed the Claude connector only touches designs and has nothing for folders or feedback. True?**

That assumption is mistaken, since the Canva connector for Claude has tools for both. For folder organization it includes three tools: `create-folder`, `move-item-to-folder` and `list-folder-items`. Their names correspond to making a folder, moving an item into a folder and listing what a folder holds. For feedback it includes one commenting tool, `add-comment-thread-to-design`, whose name refers to adding a comment thread to a design. All four appear among the 17 tools on the connector's page in the Claude marketplace on claude.com.